`lessons.md` is the file that the deploy-rollout triage reference in Anthropic's On-Call Kit points to for known causes. Claude, acting as the investigator in a team's incident channel, is told to check it for entries tagged `#deploy-rollout` before theorizing about a cause. Entries from `lessons.md` also graduate into the reference by pull request, which is how the reference grows over time.